**Turning on deletion for one kind of idle session**

Deletion of idle sessions in Claude Desktop on third-party (3P) is switched on separately for each kind of session, and any kind without a value keeps its sessions. An admin who gives a number of days only for chat, for example, gets idle chat sessions permanently deleted while Cowork and Code sessions stay on people's devices. Per Anthropic's Sep 10, 2026 changelog, the setting for chat is:

```
chatSessionRetentionDays
```

For Cowork sessions, the number of days goes in:

```
coworkSessionRetentionDays
```

Code sessions use:

```
codeSessionRetentionDays
```